**Pull request description: bump the Anthropic Python SDK to 2.0.0**

*Purpose.* This change moves our Claude API calls to API version `2026-10-21`. With the Python SDK, the way to adopt a newer API version is to upgrade the `anthropic` package to a new major version, because every major version uses the API version that was current at its release. No release before 2.0.0 uses `2026-10-21`; 2.0.0 is where it first appears.

*What changed.* The dependency on `anthropic` now points at 2.0.0, and the application prints the SDK version once, before creating the client:

```python
import anthropic
from anthropic import Anthropic

print(anthropic.__version__)

client = Anthropic()
```

*Why the print statement is here.* Editing a dependency file does not prove that a given environment picked up the new release. A known trap with this SDK is to upgrade to the latest version and then find that the expected new features are absent. The likely cause in that case is a Python environment still running an older version. `anthropic.__version__` reports what the process has loaded at runtime, so the printed line settles the question.

*How reviewers can verify.* Start the application in the environment where it normally runs and read the first line of output. It should show `2.0.0`. A lower number means that environment has not been updated and its requests are not on `2026-10-21`.

*Reference.* The SDK's repository on GitHub is https://github.com/anthropics/anthropic-sdk-python.